**Wrike plugin for Claude: range of tools**

The Wrike plugin for Claude lists 24 tools on its Claude marketplace page. Together they cover items, comments, users, the inbox, approvals, workflows, custom item types and fields, spaces, attachments, blueprints and request forms. The tool names begin with a verb such as `get`, `search`, `create` or `update`; examples include `get_my_inbox` for the inbox, `search_spaces` for spaces and `add_attachments_to_item` for attachments.